No email and a page that reads **Couldn't check any sessions** can share a cause on a self-hosted Claude Managed Agents server: risk detection reached its daily spend limit. An administrator can keep checks below the limit by selecting a smaller set of agents. For the current day, hold on until the 12:00 AM UTC reset, and then wait for the daily check or start one with **Run check**. The page names this state "Risk detection limit reached".